**Q: I'm new to this plugin and just want the agent to look things up, like a patient's conditions or allergies. What can mcp-server-fhir read?**

mcp-server-fhir, the experimental FHIR server in Anthropic's `healthcare` plugin, has twelve read tools, each carrying the `readOnlyHint` annotation that marks it as read-only:

- `status()` and `capability()`
- `search_patients` and `get_patient`
- `search_conditions`, `search_observations`, `search_medication_requests` and `search_allergies`
- `search_document_references` and `get_document_content`
- `search_resource(type, params)` and `read_resource(type, id)`

For your examples, `search_conditions` and `search_allergies` are the dedicated tools. The last pair takes the FHIR resource type as an argument, together with either search parameters or an ID. The server is meant for evaluation against test or sandbox FHIR servers and is not validated for clinical use.